**Audits, debugging and reprocessing of ASM results**

If an algorithm changes, a lab needs to know which inputs to analyze again. If a result looks unexpected, someone has to follow it back to its origin. If a value is audited, there must be proof that it came from specific raw data. Reprocessing, debugging and audits are the three reasons that the field classification guide of the Bio-Research plugin's instrument-data-to-allotrope skill gives for tying calculated values in Allotrope Simple Model (ASM) files to their inputs through a `data-source-aggregate-document`.